One full page is the threshold for Business Relationships and M&A Activity combined in the Investment Banking / M&A tear sheet of S&P Global's tear-sheet skill. An estimate above that, made before the document is rendered, is Claude's signal to start removing content in the skill's ranked cut order; the `ib-ma.md` reference in anthropics/financial-services labels this "Two-page discipline." The same file accepts thin coverage in some parts for private companies, whose profiles rest on four elements: header, business overview, financials and relationships.